After each sprint, a mobile banking app's engineering lead copies merged GitHub work into Linear by hand and posts a recap in Slack. He would like an agent to take over the chore.

In Claude Managed Agents, an agent reaches third-party services like these through MCP servers declared in its agent config, so this job calls for GitHub, Linear and Slack servers. Each one implies a credential: Linear MCP, for example, needs a Linear API token. It helps to note these while designing the agent, but they are supplied later, at session setup. There he uses a vault (an existing one, or a new one from `vaults.create()`) and calls `vaults.credentials.create()` for each MCP server.

Under `limited` networking, the environment also needs `allow_mcp_servers: true`, or every MCP server domain in `allowed_hosts`. Without that, session creation fails with a 400 naming the blocked hosts.